# FAQ: why does my evaluation batch report more finished answers than it has?

These questions come from a team that grades long reasoning problems on `claude-opus-5-6` through the Message Batches API with Resumable Messages enabled. Resumable Messages is a beta Claude API feature (header `resumption-2026-10-08`) that lets a request pause before Claude finishes its turn and continue later with a token.

**We counted every `succeeded` result as a finished answer. Is that wrong?**
It can be. Paused requests are found among the `succeeded` results. Open each result's message and look at `stop_details`. This shape marks a pause:

```json
{ "stop_details": { "resumption": { "type": "available", "token": "Er0BCkYIBxgC..." } } }
```

The `token` value is the resumption token for that unfinished turn.

**If some problems paused, is the batch on hold until we act?**
No. Pausing is something a single request does. The batch has no paused state, and the unfinished turns are picked up in a later batch after this one ends.

**How many follow-up batches should the grader expect?**
The count isn't fixed. After a batch ends, collect the results whose `resumption` has `type` `available`, submit their tokens in a new batch, and inspect that batch's results the same way when it ends. A turn leaves the cycle when it ends.

**So a result without a token is a complete answer?**
That inference is unsafe too. Turning the feature on doesn't promise a token, and a request can stop early with none. A refusal in a batch never carries a resumption token, so it has to be handled as a refused batch request to retry and not fed into the resume cycle.